**We've run Claude Code across several teams for a while. Does the Google Cloud cost webinar only discuss one company-wide spending limit?**

No, it goes finer than a single limit. Among its best practices for controlling AI costs, the webinar "How to control costs and show ROI for Claude Code on Google Cloud" includes spend caps, which are limits on spending, at three levels: by user, by team and by organization. It also covers model access rules that are enforced centrally. In the session, the presenters configure the Claude apps gateway on Google Cloud to govern spend and access.